**Q: How does the S&P Global funding-digest skill decide where each company's logo comes from?**

Step 6 of the skill, in S&P Global's plugin in the anthropics/financial-services repository, uses a two-tier local pipeline for each company featured in the key takeaways or notable deals. Its `fetchLogo` function first looks in the `simple-icons` npm package of brand icons and reports the source as `'simple-icons'`. Without a match, it generates an initial-based logo with `sharp` and reports `'initial-fallback'`.

```javascript
async function fetchLogo(companyName, outputDir) {
    const fileName = companyName.toLowerCase().replace(/[\s.]+/g, '-') + '.png';
    const outPath = path.join(outputDir, fileName);

    // Tier 1: Try simple-icons
    const icon = findSimpleIcon(companyName);
    if (icon) {
        await simpleIconToPng(icon, outPath);
        return { path: outPath, source: 'simple-icons' };
    }

    // Tier 2: Generate initial-based fallback
    await generateInitialLogo(companyName, outPath);
    return { path: outPath, source: 'initial-fallback' };
}
```